After loading a new tissue slide into her lab's existing spatial model, a graduate student still has no cell type labels for it and wonders what comes next. She is doing resolVI query mapping, in which a trained model is transferred to new data and `load_query_data` has produced `query_model`. According to the spatial transcriptomics reference in the scvi-tools skill of Anthropic's Bio-Research plugin (anthropics/knowledge-work-plugins), two steps remain. She fine-tunes the query model on the new sample with `max_epochs=20`, then predicts with `num_samples=3`. Setting `soft=False` returns labels, whereas `soft=True` would return probabilities.

```python
query_model = model.load_query_data(query_adata, reference_model=model)
query_model.train(max_epochs=20)
query_labels = query_model.predict(query_adata, num_samples=3, soft=False)
```